Claude Models on Google Cloud (Anthropic managed) assigns `"us"` as the workspace geo of every workspace. Workspace geo is the data residency setting for where data is stored at rest and where endpoint processing occurs. It can't be configured on this platform, and the Claude Console doesn't display the **Workspace geo** field there, so creating a workspace involves no such choice.